**No retry loop needed around an empty queue**

Traffic to a community theater's box-office agent comes in bursts, with long quiet stretches between them. The volunteer developer plans to wrap the queue check in a loop with a sleep, so the worker keeps asking for new sessions.

The work poller in the Python, TypeScript and Go SDKs already behaves this way for self-hosted Claude Managed Agents environments (beta). Created with `work.poller()` (TypeScript: `new WorkPoller()`; Go: `environments.NewWorkPoller()`), it long-polls: each poll waits up to 999ms by default for work to arrive, then returns, and the helper polls again automatically.

The wait is set by `block_ms` (TypeScript: `blockMs`; Go: `BlockMs`), in milliseconds. A number must be between 1 and 999, so the default is also the longest wait available. A value such as 250 shortens each poll, while 2000 is out of range.